**Q: Our Claude org Owner is out this week, so I assume the On-Call Kit is completely blocked until they provision the Slack bot?**

It isn't blocked. Phases 0–3 of the On-Call Kit's guided setup can be run from a local Claude Code session in the repo, before Claude Tag (@Claude in your Slack channels) is provisioned at all, and no admin is needed for them. What depends on the Owner is Phase 4: the kit's TAG-SETUP.md says to get Claude Tag ready before that phase, and its gate passes when @Claude can read the repo from your on-call channel. Work through Phases 0–3 locally while the provisioning request waits.